# Preflight checklist for an engineer deploying the Claude Enterprise MCP tunnel stack to Kubernetes

**Capacity.** Reserve room for three pods at 1 CPU and 1 GiB of memory each, which totals 3 CPUs and 3 GiB in requests. Two pods run, and a rollout adds one.

**Tools.** Have `kubectl`, Helm 3.19 or later, cosign 3 or later, and OpenSSL 3 available.

**Network.** Confirm that the firewall permits DNS and outbound TCP 443 to the required hostnames. Where the organization uses an IP allowlist, ask an Owner to add the egress address of the deployment or its forward proxy. Set up any forward proxy first, unless that is already done for this install.

**Release.** Check the signature and the provenance of each artifact, using digests from the MCP tunnel releases page. For the proxy image, the two commands are:

```bash
cosign verify \
  --certificate-identity-regexp '^https://github\.com/anthropics/(mcp-gateway|tunnel)/\.github/workflows/publish\.yml@refs/heads/main$' \
  --certificate-oidc-issuer https://token.actions.githubusercontent.com \
  us-docker.pkg.dev/anthropic-public-registry/images/tunnel-gateway@<gateway-digest>

cosign verify-attestation --type slsaprovenance1 \
  --certificate-identity-regexp '^https://github\.com/anthropics/(mcp-gateway|tunnel)/\.github/workflows/publish\.yml@refs/heads/main$' \
  --certificate-oidc-issuer https://token.actions.githubusercontent.com \
  us-docker.pkg.dev/anthropic-public-registry/images/tunnel-gateway@<gateway-digest>
```

Run the same pair, with identical flags, against the other two references:

```
us-docker.pkg.dev/anthropic-public-registry/charts/tunnel@<chart-digest>
us-docker.pkg.dev/anthropic-public-registry/images/tunnel-client@<client-digest>
```

Deploy only after the chart and both images pass both commands, and use the same digests in the later install steps.